**Staff on standard Mac accounts get an admin password prompt whenever Claude Desktop updates. We installed from the DMG. Fix?**

The install method causes it. In a third-party (3P) deployment, macOS asks a standard user for an administrator's name and password before a Claude Desktop update installs when the app is in `/Applications` from the `.dmg`, or when it came from a `.pkg` earlier than 7.37095.0.

Deploy the `.pkg` of Claude Desktop 7.37095.0 or later. It must be at least as new as the app already on the Mac, because macOS leaves a newer app unchanged and still reports success. Deploy it with your MDM, without repackaging it, while Claude Desktop isn't running.